**Supplying a scripted Claude Code run with what it needs**

A script that calls `claude -p` can hand over its requirements explicitly on the command line, using `--settings`, `--mcp-config`, and `--append-system-prompt`. Check whether the run relies on hooks before deciding how to launch it. Under bare mode, which skips repo and home-directory configuration, hooks delivered through the settings flag won't execute. A run that must have those hooks therefore shouldn't be started with `--bare`.